**`AnthropicError` and `APIError`**

`AnthropicError` is the error type that the Anthropic SDK for TypeScript (`@anthropic-ai/sdk`) uses for failures coming from SDK- or API-specific logic. Such a failure throws `AnthropicError` or one of its subclasses, which lets callers catch the SDK's failures in one place. An API failure is an `APIError` or a subclass of it. One case is handled specially: an error event in a stream throws a plain `APIError` that has no status.